**Sending a prompt exactly as written**

Prompt text can contain an `@path` reference or start like a slash command when the host wants neither interpreted. The Claude Agent SDK for TypeScript has had a way to pass such text through untouched since release 0.3.280, with Claude Code 2.1.248+. Paths stay unexpanded, slash commands are not dispatched, and current CLIs also leave out ambient attachments. The option to set is `verbatimPrompts`.